Upload first, then ask: that is the order for working with a PDF through the Claude Files API in the Anthropic C# SDK (12.41.0 or later, no beta header). Step one sends the file and yields metadata containing an identifier. Step two sends a request to `claude-opus-5-6` that cites this identifier. The upload is `client.Files.Upload`, its result is `FileMetadata`, and the request is `client.Messages.Create`.

```csharp
FileMetadata paper = await client.Files.Upload(new FileUploadParams
{
    File = new BinaryContent
    {
        Stream = File.OpenRead("paper.pdf"),
        FileName = "paper.pdf",
        ContentType = new("application/pdf"),
    },
});

var reply = await client.Messages.Create(new MessageCreateParams
{
    Model = "claude-opus-5-6",
    MaxTokens = 1024,
    Messages =
    [
        new UserMessageParam
        {
            Content = new List<ContentBlockParam>
            {
                new DocumentBlockParam { Source = new FileDocumentSource { FileID = paper.ID } },
                new TextBlockParam { Text = "List the main findings." },
            },
        },
    ],
});
Console.WriteLine(reply.ID);
```